Work that Claude Security runs for an organization shows up in the legacy Claude Enterprise cost report as `cc_security_autopatch`, and Claude Tag in Slack shows up as `claude-tag`. Further surface labels include `science`, `claude_meetings`, `chat_cowork_unified`, `claude_design`, `claude_in_chrome`, `office_agent`, `cowork`, `claude_code` and `chat`. Usage that cannot be tied to a known surface can be null, and some unattributed usage is labeled "other". These labels fill the `product` field of `GET /v1/organizations/analytics/cost_report` (Claude Enterprise plan, `read:analytics` key), which stays null without `group_by[]=product`.